**Q: Our senior engineers want Claude Code to take on a whole migration in one go. What do I enable in Claude Enterprise, and is there a catch?**

Grant the Claude Code dynamic workflows capability in their custom role. Dynamic workflows in Claude Code let Claude run large engineering tasks, such as migrations, audits, and codebase-wide bug hunts, from start to finish in a single session.

The catch is time and consumption: these runs can last for hours and use more tokens than a typical session. Since it is a separate capability on the Claude Enterprise plan, you can grant it through a role assigned only to the senior engineers' group. Their roles must be set to "Custom," and the feature must be enabled at the organization level first.